**How an MCP server asks the user for more information**

A server that needs further input from the user goes through the client in version 2026-07-28 of the Model Context Protocol (MCP). It issues the method `"elicitation/create"` with parameters that match either `ElicitRequestFormParams` or `ElicitRequestURLParams`; the union of those two is called `ElicitRequestParams`. The message travels from server to client, and the schema defines it as `ElicitRequest`:

```ts
interface ElicitRequest {
  method: "elicitation/create";
  params: ElicitRequestParams;
}
```